**Q: I assume the "slow command" reminder for Claude Opus 5.6 saves time by getting the model to skip tests. Is that what it says?**

No, it tells Claude Opus 5.6 to keep running every test and check just as often, slow ones included. The reminder, sent as a system message through the Claude API after a slow command, opens like this:

```text
One of your commands was slow. From now on, make slow commands finish sooner. Still run every test and check you normally would, just as often, including the slow ones.
```

It then asks for speed in two ways. Slow commands such as test suites should be split into independent parts that run at the same time in one tool call. Scripts written to check or measure something should finish in about a minute, unless a reliable answer needs a longer run.